**Q: We're retiring an old cost code and stripping it from our claude.ai projects. Will that wipe its history from our reports?**

The history stays where it is. In Usage and Cost Analytics API reports by project tag (a beta feature for Claude Enterprise organizations), usage is attributed to the tag value that its project carried when the usage happened. Removing a tag, or changing it to a different value, doesn't move anything that came earlier.

Say a project had `cost_code` set to `CC-4410` until you removed the tag. Usage from before the removal still reports under `CC-4410`, while usage after it has no value and shows as `null`. Had you switched to a new code instead, only later usage would count toward it.